**Q: Can Claude Code plugins help keep a team consistent, or help people use a library I maintain?**

Anthropic lists both as common use cases. Its October 9, 2025 announcement says plugins help standardize Claude Code environments around a set of shared best practices.

The first case is enforcing standards. Engineering leaders can maintain consistency across their team by using plugins to ensure that specific hooks run for code reviews or testing workflows. Hooks customize Claude Code's behavior at key points in its workflow.

The second is supporting users. Open source maintainers, for example, can provide slash commands, which are custom shortcuts for frequently used operations, that help developers use their packages correctly.